# One pipeline, three inputs: CA fingerprints for MCP tunnels

Printing the fingerprint of the certificate authority (CA) behind a Claude Enterprise MCP tunnel install involves two jobs: locating the CA certificate and formatting its SHA-256 fingerprint. On release 3.0.0 or later, the second job is identical everywhere. Before 3.0.0, you ask your Anthropic account team for the fingerprint and revoke nothing in the meantime.

**The shared part.** `openssl x509 -noout -fingerprint -sha256` computes the fingerprint. Then `cut -d= -f2` drops the label, `tr -d :` deletes the colons, and `tr A-F a-f` lowercases the letters. What remains is 64 hexadecimal characters.

**Input from a Kubernetes secret.** Helm keeps the certificate under the `ca.crt` key of the `mcp-tunnel` secret, so it is extracted and base64-decoded first. Argo CD and `kubectl apply` installs, Kustomize included, run the same line. An install with a different name uses that name in place of `mcp-tunnel`.

```bash
kubectl -n mcp-tunnel get secret mcp-tunnel -o jsonpath='{.data.ca\.crt}' | base64 -d |
  openssl x509 -noout -fingerprint -sha256 | cut -d= -f2 | tr -d : | tr A-F a-f
```

**Input from the deployment directory.** Docker Compose reads `data/ca.crt`. Run this in the deployment directory, on the first host if you added hosts.

```bash
sudo cat data/ca.crt | openssl x509 -noout -fingerprint -sha256 | cut -d= -f2 | tr -d : | tr A-F a-f
```

**Input from your own CA.** An install that serves your own server certificate uses neither command above, whichever way it is deployed. Change to the directory holding the `ca.crt` of the CA that signed the install's deployed `tls.crt`, then run:

```bash
openssl x509 -in ca.crt -noout -fingerprint -sha256 | cut -d= -f2 | tr -d : | tr A-F a-f
```